**`workspace.git_worktree` and `refreshInterval` for the Claude Code status line**

`workspace.git_worktree` is a field in the JSON input that Claude Code gives to the status line. It is set whenever the current directory is inside a linked git worktree, and the changelog lists it as added under both 2.1.97 and 2.1.98. `refreshInterval` is a status line setting from 2.1.97 that re-runs the status line command every N seconds.